# Forum thread: Resumable Messages questions from an Amazon Bedrock user

**Question.** We run `claude-opus-5` on Amazon Bedrock. Interactive traffic goes through Converse on `bedrock-runtime`, nightly jobs use batch inference, and staging has its own AWS account. How much of this can use Resumable Messages, the feature that continues a stopped turn with a resumption token? Can we also make requests stop sooner than an hour?

**Accepted answer.** The feature is a beta on Amazon Bedrock and isn't offered in AWS GovCloud, so confirm that point first. After that, each part has its own answer.

*Interactive traffic.* Converse won't work. On `bedrock-runtime`, move these calls to the InvokeModel API, where streaming and non-streaming calls are both fine.

*Nightly jobs.* A request inside a batch inference job is never given a resumption token, and it can't send one either. That holds for `bedrock-mantle` as well as `bedrock-runtime`.

*Staging.* Normally a token belongs to the organization and workspace that received it. On Amazon Bedrock the AWS account takes their place, so a token received in production is unusable from the staging account. A token of the `available_on_other_model` kind is additionally bound to the platform.

*Stopping sooner.* The server timeout, meaning how long the API works on one request, defaults to 60 minutes. Send the beta header `resumption-2026-10-08` and set the top-level field `server_timeout_minutes` to an integer between 15 and 60. A resuming request may use a different value from the request before it.

**Follow-up.** Could message threads hold the conversation for us instead?

**Reply.** No. Amazon Bedrock doesn't have message threads, with Resumable Messages or without it.